Two prototypes of a museum exhibition planner sit side by side, one on the Messages API and one on Claude Managed Agents. The developer never gave the second one internet access, yet it looks things up, while the first one does not.

The two products treat the web search tool differently. With the Messages API, a request gets web search when a `web_search` tool is added to its `tools` list. Options live on that tool entry, including `max_uses`, the domain lists and `user_location`:

```json
{
  "type": "web_search_20250305",
  "name": "web_search",
  "max_uses": 5,
  "allowed_domains": ["example.com"]
}
```

Managed Agents needs no such step, because web search is on by default in the agent toolset. That form comes without `max_uses`, `citations` or `cache_control`, so the planner's cap of five searches belongs only to the Messages API prototype.